A junior developer gets a bug report: his Zoom App works during calls but breaks when someone opens it from the main Zoom window beforehand. His startup code always asks for meeting details.

The cause is covered in the Zoom Apps SDK reference of the partner-built Zoom plugin in Anthropic's knowledge-work-plugins repository. In the `inMainClient` running context, the app runs in the main Zoom window, not during a meeting, and is used for dashboards, settings and pre-meeting setup. It has no meeting context, no participants and no sharing, so `getMeetingContext()` will fail. `getUserContext()` still works, and `connect()` can still be used to sync with a meeting instance later.

His fix is to check the response from `zoomSdk.config()` and skip the meeting call there:

```javascript
if (configResponse.runningContext === 'inMainClient') {
  // NO meeting APIs available - getMeetingContext() will fail
  const user = await zoomSdk.getUserContext();
  console.log('Name:', user.screenName);
}
```